A junior associate is setting up a file for a software client that wants its open source licences checked. The intake asks what kind of work this is, and she is unsure whether there is a category for it.

There is one. The matter-workspace skill in the ip-legal plugin of Anthropic's claude-for-legal repository asks for a matter type when a user runs `/ip-legal:matter-workspace new <slug>`, and it tells Claude to read the plugin's practice profile for typical categories. For ip-legal it offers nine:

- trademark clearance
- trademark enforcement
- DMCA
- patent FTO (freedom to operate)
- patent infringement
- IP clause review
- OSS (open source) compliance
- portfolio maintenance
- other

Her licence check belongs under OSS compliance. Work that fits none of the eight named types goes under "other". The choice is recorded in the matter's `matter.md`.